**Decision Guide: Is Adobe CX Enterprise Coworker a Fit?**

Four questions help a team weigh Adobe CX Enterprise Coworker, a plugin for Claude, against what its Claude marketplace listing says.

**Who will use it, and for what?**
The intended users are marketers and business practitioners working across Adobe CX Enterprise. Using natural language, they can get at insights, analyze customer experiences and finish marketing tasks.

**How much product knowledge do those users have?**
According to the listing, deep product expertise is not required. It says that Coworker helps marketers turn ideas into action, make decisions faster, and both expedite and automate their workflows.

**What language will the prompts be in?**
English is the only language in which AI Assistant is currently supported, the listing says. Its warning on this point is: "Non-English inputs may produce inconsistent or erroneous results." A team that plans to write prompts in another language would be working outside the supported language and should expect that results may be unreliable.

**Will prompts contain personal data?**
If they will, the listing's guidance sets two limits. Users should add only the personal data that is necessary, and they should add it only if they have the right to use it. Holding the right to use some data does not remove the first limit, and needing the data does not remove the second.